The sandbox chart's `helm upgrade` is what applies a restored idle cleanup limit on a Kubernetes deployment of self-hosted Claude Managed Agents after a rollback. Copy out the session files that you want, since sessions past the limit can lose `/workspace` files within minutes. Put the `dispatcher.retentionDays` values that you wrote down back into the running release's sandbox values files. Then run the command from that release's archive once per environment, substituting its Helm release name, namespace, and values file. Hold off while on 0.17.x or earlier, or soon after a restore.

```bash
helm upgrade cma kubernetes/chart --namespace cma -f cma-values.yaml --wait
```